No member tool of the Anthropic TypeScript SDK's browser toolset (`browser_toolset_20260801`, a beta helper) can respond to a native browser dialog. When your driver dismisses one, it records the event as `{ type: 'dialog_dismissed', kind, message }`, once per dialog. That entry travels with the other state changes, namely opened tabs and downloads, whose shapes are the generated `BetaBrowserStateChange` types. The driver drains all of them into `state_changes` and lists every tab that is open under `tabs`. Both go in the value returned by `browserState(ctx)`, the driver's report of the browser.